When defining types for a Claude integration, a developer needs a looser type for what is sent than for what is received. The sending side has to allow two forms, a string like `"Hello, Claude"` or an array of blocks. The receiving side needs one form, an array of blocks like `[{"type": "text", "text": "Hello!"}]`. The field in question on both sides is `content` in the Claude Messages API.